**"First thing on screen", "first answer text" and "done"**

"First thing on screen", "first answer text" and "done" are the three timings that the Claude Cookbook's latency optimization notebook reports for a streamed Claude API reply. The first is the earliest thinking or answer text to arrive. The second covers answer text only and falls back to the end-of-reply time when no answer text came. "Done" is time to last token (TTLT). In the Python below, `marks` holds seconds under `"thinking"`, `"text"` and `"done"`, with the first two left out if nothing of that kind arrived.

```python
timings = {
    "first thing on screen, s": min(marks.values()),
    "first answer text, s": marks.get("text", marks["done"]),
    "done, s": marks["done"],  # TTLT
}
```